The maker of a network-security training simulator uses his own encryption key with Claude Platform. His lessons discuss attack techniques, and he wonders whether an automated scan alone could cause Anthropic to keep a copy of a conversation outside that key.

His key is attached through customer-managed encryption keys (CMEK). Anthropic may preserve specific records under Anthropic-managed encryption in three narrow cases: legally required retention, exigent risk of serious harm such as offensive cyberattacks, and violations of Section D.4 of the Commercial Terms of Service or equivalent terms in another applicable agreement with Anthropic.

Outside of CSAM screening, that preservation requires a human reviewer's explicit decision, and it follows Anthropic's retention policy for commercial data. CSAM screening is the stated exception. In every other case a person has to decide, and the retention policy for commercial data governs the preserved records.